Does a request skip your interceptors once you bring your own transport to the Anthropic SDK? It doesn't. Say a Go service passes `option.WithHTTPClient()` and also registers two interceptors with `option.WithMiddleware(first, second)`. Both finish their outbound "before" code first, and only then does the service's own HTTP client receive the request. SDK middleware stays in the path when a custom HTTP client is set.